**Meeting and webinar dashboards in the Zoom Accounts API: a comparison**

The Dashboards tag of the Zoom Accounts API holds 26 operations, according to the Accounts reference in the Zoom plugin for Claude. Every one of them is a `GET` request under `/metrics`, and together they cover chat, client feedback and versions, CRC port usage, meetings, webinars, meeting quality and Zoom Rooms. Two families within the tag, meetings and webinars, share one structure of seven paths each.

| Purpose | Meetings | Webinars |
|---|---|---|
| List | `/metrics/meetings` | `/metrics/webinars` |
| Details | `/metrics/meetings/{meetingId}` | `/metrics/webinars/{webinarId}` |
| Participants | `/metrics/meetings/{meetingId}/participants` | `/metrics/webinars/{webinarId}/participants` |

The remaining four paths in each family extend the `participants` path, and the suffixes are identical for meetings and webinars:

- `/qos` lists QoS (quality of service) for the participants.
- `/{participantId}/qos` gets the QoS of a single participant.
- `/satisfaction` gets the feedback given after the event.
- `/sharing` gets sharing/recording details.

The differences are in naming. A meeting path uses the segment `meetings` and the placeholder `{meetingId}`, and a webinar path uses `webinars` and `{webinarId}`. Operation IDs mostly swap one word, as with `dashboardMeetingParticipantQOS` and `dashboardWebinarParticipantQOS`. The feedback operations break that naming pattern: post-meeting feedback is `participantFeedback`, and post-webinar feedback is `participantWebinarFeedback`.

A full pair shows the symmetry:

```
GET /metrics/meetings/{meetingId}/participants/satisfaction
GET /metrics/webinars/{webinarId}/participants/satisfaction
```